Users of Sofia's file-search tool keep asking why the listing shows one release number while the npm package they install shows another. For a local Model Context Protocol (MCP) server published to the MCP Registry (currently in preview), the best practice is to make the top-level `version` in `server.json` match the version of the underlying package, precisely to prevent this confusion.

```json
{
  "version": "1.2.3",
  "packages": [
    {
      "registryType": "npm",
      "identifier": "@my-username/my-server",
      "version": "1.2.3",
      "transport": { "type": "stdio" }
    }
  ]
}
```

Here both fields read `1.2.3`. Sofia cannot repair the mismatched entry, since published metadata is fixed, so she aligns the numbers in her next publication. A server with several packages follows a different rule: its `version` states the overall release.